**Developers are told a model is not available on Bedrock**

An AWS region may not serve a bare foundation-model ID on demand. When Claude apps gateway forwards such an ID to Amazon Bedrock, Claude Code users get `model <id> is not available on bedrock`. The gateway's log confirms the cause: from v2.1.295 it says `runs only through an inference profile here`, while earlier versions show the AWS refusal with the words `with on-demand throughput`. Find the cross-region inference profile ID for the geography of the upstream (an EU region uses an `eu.` ID) and map the model to it under `models:` in the gateway configuration.